Sign in with Claude, a beta service whose endpoints and behavior can change, gives an app a sign-in connection when a user approves offline access. That connection lets the app get new ID tokens without another sign-in. Either the app or the user can end it, and Anthropic sends the app no notification when it ends. The signal arrives with the next token refresh, which returns `invalid_grant`, so the app's refresh code has to handle that error.